A procurement analyst gets a long email from his director asking for a supplier review. The job will pass through his inbox, a written memo, a spreadsheet and a slide deck, and he dreads describing the assignment again each time he switches programs.

Claude for Microsoft 365 is built for this, because most work doesn't live in one application. As Claude moves between tasks in Excel, PowerPoint, Word and Outlook, it keeps the full context of a single conversation. The analyst can triage the email in Outlook, open the attachment in Word to draft a memo in his team's template, build the supporting analysis in Excel, and turn it into a deck in PowerPoint. At none of these steps does he need to re-explain what he is working on.